To talk to Deepgram for speech-to-text, the Claude Cookbook's Python notebook from April 10, 2024 first builds a client object from the user's Deepgram API key, which is stored in `DG_KEY`. One import line brings in the three names its transcription cell relies on: `FileSource` for the audio payload, `PrerecordedOptions` for the transcription settings, and the client class itself.

```python
from deepgram import DeepgramClient, FileSource, PrerecordedOptions

deepgram = DeepgramClient(DG_KEY)
```

The client class is `DeepgramClient`, and the instance is named `deepgram`.